**Where do my Desktop MCP servers run during an SSH session?**

*I figured the servers in `claude_desktop_config.json` would keep running on my laptop, since that's where the file lives. Do I really need to install anything on the remote box?*

You do. In a Claude Desktop SSH session, where Claude Code runs on a remote machine, most MCP (Model Context Protocol) servers from `claude_desktop_config.json` start on that remote machine. The commands those servers run must be installed there.

There is a security consequence too. Desktop sends each server's arguments and its `MCP_` environment variables to the remote machine. Leave secrets out of both unless you trust that machine to hold them.